A developer building a data-cleaning agent for a survey platform has split the job in two. A Python loop on the host picks up sessions, and a detached container does the work for each. He has to settle which side reports that a job is over, given that the loop moves on as soon as a container has started.

In the sandbox-per-session pattern of self-hosted Claude Managed Agents (beta), the launched sandbox owns the stop call. The Python SDK's poller, which claims work items from the environment's queue, is told so through `auto_stop=False`:

```python
async for work in client.beta.environments.work.poller(
    environment_id=environment_id,
    environment_key=environment_key,
    auto_stop=False,  # the launched sandbox owns the stop call
):
    await launch_container(work)
```

Here `client` is an `AsyncAnthropic` created with the environment key as `auth_token`, and `launch_container` is his own function that starts the container.